**Our gateway routes traffic across several Claude models. Can it look up what each one supports when it starts, or does a human have to maintain that table?**

It can look that up itself. Claude Platform has a Models API for querying a model's limits and capabilities from code, so your gateway can fetch the details at startup without depending on a hand-edited table. The list endpoint is documented at https://platform.claude.com/docs/en/api/models/list.

For comparison, the published specifications for Claude Sonnet 5.6 (`claude-sonnet-5-6`) give a context window of 1M tokens and a maximum output of 128K tokens on the synchronous Messages API. When the program itself has to know a model's limits while it runs, the Models API is the feature to build on.